**Hook events and their capabilities**

The plugin-dev hook-development skill pairs several Claude Code hook events with a key capability. PreToolUse validates a tool call before it executes. PostToolUse reacts to the result a tool produced. Stop and SubagentStop enforce completion standards, the first for the main agent and the second for subagents. SessionStart loads project context. A hook here means a script that Claude Code runs in response to one of these events.